**Less to show on screen after tuning a request**

A team's dashboard lists each note that Claude Fable 5.2 writes before calling a tool, retrieved through the Claude API with `display: "updates"` and the `thinking-display-updates-2026-08-18` beta. After a configuration change, the list fills more slowly, although the rendering code is untouched. These notes are progress updates, and the model produces fewer of them under one particular change, as do the other models that support the beta feature. That change is an increase in the effort setting.